People who invest with Scalable Capital and want to look through their portfolio, research securities or manage their investments from within Claude can do so through a plugin built for that connection. It is named Scalable Capital and appears in the Claude marketplace on claude.com. The plugin links Claude to the user's Scalable account after the user authorises the connection, and its listing notes that the user bears the risks of investing.